**Organization settings > Plugins & skills: access and prerequisites**

Organization settings > Plugins & skills is the page in Claude where an organization's plugins are managed. Owners and Primary Owners can use it on both Team and Enterprise plans. Enterprise plans add one more group: members holding a custom role that includes managing the organization's libraries. Before plugin marketplaces (the collections through which owners distribute plugins to members) can be used at all, two features must be enabled for the organization, Cowork and Skills. Having only one of them on is not enough.